To keep continuous integration offline, a chess-lesson planner intercepts outgoing web requests in its tests and hands back prepared Claude answers. The team is about to move the `anthropic` Python SDK from 0.x to 1.x and assumes the tests need no attention.

They need a review. In 1.x the SDK's HTTP layer moved from `httpx` to `httpx2`, its maintained fork. HTTP mocking that patches `httpx` no longer sees SDK traffic, and the failure is silent: nothing announces that the interception stopped applying.

These strings locate the affected tests:

```bash
rg -n -F -e "respx" -e "pytest_httpx" -e "httpx_mock" -e "vcr" -e "MockTransport"
```

The team checks each match for whether it is meant to intercept Anthropic SDK requests. Matches of that kind are tests to edit, and each edited test has to stay meaningful.